**Q: Whenever I launch Claude Code I see `>0q` printed, and after quitting there's a `>4m` left behind. What is that junk?**

Those fragments are the tail ends of two control sequences that Claude Code sends. Terminals built on a VTE library older than version 0.53 print them as text: `>0q` shows up at startup and `>4m` shows up after exit.

Update Claude Code to v2.1.301 or later to stop it. Starting with that version, Claude Code skips both sequences when it identifies a terminal built on such an old VTE library. If the characters still appear after the update, run `echo $VTE_VERSION` in the terminal's shell, where a result below `5300` on a VTE-based terminal means the library predates 0.53.